Pressing Escape while speaking to Claude on a whiteboard ends the dictation but keeps the dictated words in the chat box. Selecting the microphone again has the same effect. Claude receives the text only after you press Return or select the send button. These controls belong to the dictation feature of Claude Whiteboards, a beta shared board, where the microphone that begins dictation sits beside the send button.